A nightly run and a hotfix run that use the same API key leave the same `api_key_id` on their versions in Claude Platform's Plugins API. If the hotfix upload loses its response, a matching `created_by` cannot say which run made a new version. A run that never learned its key's ID is stuck in a similar way. The extra test for both is `release_notes`: check whether the version's value equals what this run uploaded.